ClassDojo is an education platform that uses Claude to power Sidekick, its AI teaching assistant. Anthropic's article "Building AI agents for startups," dated November 3, 2025, described ClassDojo as serving 45 million users across 90% of US elementary schools. The same article said Sidekick compresses admin work that used to take teachers 20-30 minutes per class roster down to seconds.